**Questions about plan eligibility for Claude domain claiming**

*What does domain claiming do, and who can use it?*
It gives admins on a Claude Enterprise plan a way to find personal Claude accounts on a verified company domain, claim them, and migrate them into the Enterprise workspace. Organizations use it to consolidate accounts on day one of a deployment while letting people keep their work. No plan other than Enterprise supports it.

*We're on the Team plan. What can we do about personal accounts on our domain?*
As a Team admin you can verify the domain and block the creation of new personal accounts. Claiming or migrating existing accounts isn't available to you. Individuals on a Team plan can still move their own personal accounts voluntarily.

*We're on Enterprise. Which accounts can we claim?*
Individual accounts on Free, Pro, and Max can be claimed. Accounts that belong to a Team plan cannot.

*Does it matter where we bought our Enterprise plan?*
Domain claiming is available, and works the same, whether the plan was purchased directly through Anthropic or through the AWS Marketplace. The purchase channel does change what people see if the organization runs short of seats.

*What happens when there aren't enough seats for migrated users?*
With a plan purchased directly through Anthropic, the admin sees an error message in organization settings that prompts them to buy more seats. With a plan purchased through the AWS Marketplace, the message goes to the migrated users: when they try to log in after the migration, they are asked to contact their admin.